**Pulling nearby messages during an investigation**

*Our Safety Case lists three flagged messages. I have IDs for the same user's earlier messages in our logs and want them for context. My token has `flagged_messages:read`, so can I request those too?*

Only if a Safety Case lists them. On Claude Platform, an access token with the `flagged_messages:read` scope can read a message through the Safety Cases API (in beta, part of the Compliance API) only when one of your organization's Safety Cases names that message. A Safety Case names its flagged messages in `transcripts`. The token covers every workspace in its organization, but that reach doesn't extend to unlisted messages. One more limit applies to listed ones: an access token can't read a message that was sent with a user profile.